Company-wide standards and project-level guidance can both be supplied to Claude Code through files that it references automatically. For standards meant to apply across the company, an organization deploys the files to system directories. For a single project's architecture and its contribution guidelines, it creates a repository-specific file instead. In both cases the file is named CLAUDE.md.